**Q: New to the Claude API here. Could someone show me one Python call that has both tools and thinking? I keep finding them explained separately.**

With the Anthropic Python SDK and Claude Sonnet 5.5, both go in the same `client.messages.create` call:

```python
import anthropic

client = anthropic.Anthropic()
response = client.messages.create(
    model="claude-sonnet-5-5",
    max_tokens=16000,
    thinking={"type": "adaptive", "display": "summarized"},
    output_config={"effort": "xhigh"},
    tools=tools,
    messages=[user_message],
)
```

`tools` is your list of tool definitions, each with a `name`, `description` and `input_schema`. `user_message` is a dictionary with `"role": "user"` and a `"content"` string. The `thinking` argument enables adaptive thinking and requests a readable summary, while `effort` sets how hard the model thinks. Thinking tokens count toward `max_tokens`, so 16000 leaves headroom.